The team behind a board-game rules assistant sends a long rulebook as its system prompt. They notice that whenever a long chat gets summarized, the rulebook is written to the cache again, although not a word of it changed.

This follows from how threshold compaction interacts with prompt caching on the Claude Messages API. Threshold compaction (beta, header `compact-2026-01-12`) summarizes older context once input tokens hit a trigger. The resulting summary is new content, so it has to be written to the cache. If the request has no additional cache breakpoints, that event also invalidates the cached system prompt, and the prompt is re-cached together with the summary.

The remedy is a `cache_control` breakpoint, `{"type": "ephemeral"}`, at the end of the system prompt. The rulebook then stays valid in the cache while only the summary is newly written.